Anneke leads a data team at a regional newspaper whose systems live on Google's cloud. She would like Claude to help on her team's GitHub pull requests through that account, and she needs to know which login step and which secrets to prepare.

The documented Claude Code Action workflow for GCP Vertex AI answers both questions. Claude Code Action (`anthropics/claude-code-action`) runs Claude Code on PRs and issues and reaches Vertex AI only through OIDC (OpenID Connect). The example authenticates with `google-github-actions/auth@v2`, passing `workload_identity_provider` and `service_account` from two secrets, before running the action with `use_vertex: "true"`.

```yaml
- name: Authenticate to Google Cloud
  uses: google-github-actions/auth@v2
  with:
    workload_identity_provider: ${{ secrets.GCP_WORKLOAD_IDENTITY_PROVIDER }}
    service_account: ${{ secrets.GCP_SERVICE_ACCOUNT }}

- uses: anthropics/claude-code-action@v1
  with:
    use_vertex: "true"
    claude_args: |
      --model claude-4-0-sonnet@20250805
```

In the complete example, a GitHub App token step sits between the two, and the permission `id-token: write` is granted.